Everything in Azure is ready at an architecture studio, and the developer of its meeting-minutes tool assumes that adding the studio's own key to Claude is all that remains. Nobody has checked the Claude organization itself.

Using a customer-managed encryption key (CMEK) from Azure Key Vault has its own prerequisites in Claude. Three concern the organization:

- CMEK is turned on for it.
- The Compliance API is on.
- Anthropic has approved it for Access Transparency.

The fourth concerns the person doing the setup. On Claude Platform, that person has to be an Organization Admin. On Claude Enterprise, the required role is Owner or Primary Owner, and some features turn off or change under CMEK, so an Enterprise team should learn which ones before starting. A developer who holds none of these roles has to pass the Claude steps to a colleague who does.